**Q: Could we pilot a customer-managed key with just five volunteers inside our existing Claude Enterprise organization?**

Not inside that organization. On Claude Enterprise, a customer-managed encryption key (CMEK) covers the entire organization, and you can add only one. Adding your AWS KMS key turns off or changes some features for every user, so your five volunteers would bring everyone else along.

You also couldn't end the pilot afterward. Adding the key can't be undone: it can't be removed from the organization or replaced, and Anthropic can't recover the protected data if the key is deleted. Run the trial in a separate organization, put the volunteers there, and add a key to your main organization only after you know which features turn off or change.